Claude Opus 5.6 has a known weak spot under adaptive thinking, the Claude Platform feature in which the model determines whether and how long to reason. When a prompt asks for only a number and the effort level is `low` or `medium`, the model occasionally skips steps and gets the calculation wrong. The prevention is to have Claude Opus 5.6 work out its calculations.